Disk is tight on a food truck ordering app's small server, so the developer proposes discarding everything about an Anthropic access event once it has passed its check.

Those records are needed later. In the Access Transparency transparency log (beta, Compliance API), each logged event has an index, served as `transparency_log_leaf_index`, and a leaf, the bytes that the log hashes for it. Whenever the verifier reads an event again from the Activity Feed, it must have the same index and the same leaf bytes as when it was verified, and it may not lose the index it had. That comparison requires a saved record of each verified event, stored along with the verified checkpoint (the log's signed statement).

A run that re-reads only recent events re-checks only those. To re-check older events, the developer verifies the kept copies again.